A product deployed to both Google Cloud and Microsoft Foundry may want one model that can summarize on request everywhere it runs. Seven models appear on the on-demand compaction beta list (Messages API, header `compact-2026-09-04`) for the Anthropic managed and Google managed Google Cloud offerings and for Foundry hosted on Anthropic or on Azure. They are Claude Haiku 5.5, Claude Sonnet 5, Claude Sonnet 5.5, Claude Sonnet 5.6, Claude Opus 4.8, Claude Opus 5 and Claude Opus 5.5.